**We run Claude Desktop as a third-party (3P) deployment on managed Macs and Linux machines. How do I switch off the new shell prompts for everyone?**

Those prompts arrived with Claude Desktop v5.11492.5 (2026-11-13), which made most shell commands in Claude Code's sandbox ask first. The sandbox is the default on managed macOS and Linux. To undo it, add `"autoAllowBashIfSandboxed": true` to the `sandbox` block of Claude Code's `managed-settings.json`. For SSH sessions, edit the file on the host. A newly created file also needs a top-level `"parentSettingsBehavior": "merge"`:

```json
{
  "parentSettingsBehavior": "merge",
  "sandbox": {
    "autoAllowBashIfSandboxed": true
  }
}
```

One exception matters: if a deployment runs every session on a server (not an SSH host) and none on the device, leave this key out of that server's managed settings, or the server refuses to start sessions.